# How to test prompt cache durations on your own workload

The Claude API offers 5-minute and 1-hour prompt cache durations, and keep-alive requests (small calls that refresh the 5-minute cache in a pause) add a third setup. Anthropic's September 24, 2026 triage benchmark on Claude Sonnet 5.5 suggests how to compare them.

1. **Price from `usage`.** Compute each session's cost from the response `usage` fields at the model's list prices.

2. **Start with a case you can predict.** With no pauses, the 1-hour write price implies the 5-minute setting should be about 20% cheaper on Claude Sonnet 5.5. The measured average was 19%, and with 2-minute pauses, which stay inside the window, it was 21% to 24% in every run.

3. **Measure noise with a control pair.** A keep-alive session with no pauses sends nothing extra, so it equals a 5-minute session. Anthropic saw such pairs differ by up to 23% in a single run. Treat a few percent in a three-run average as unresolved.

4. **Record where pauses fall.** With 5% of turns paused, the 5-minute setting averaged 5% above the 1-hour setting, within variation, because that draw's pauses hit small prefixes. At 10% paused the gap was plain: 54% more on average, and 36% to 73% more across runs.

5. **Log keep-alive failures.** A timeout lets the cache expire. In one run 2 of 39 keep-alive requests timed out, cache writes rose to 214,000 tokens from the 80,000 to 85,000 of the other runs, and the session cost 38% more than its 1-hour counterpart. Report such runs separately, as Anthropic did, and keep them in view as a risk.